The treasurer of a small food bank has one slot on next week's board agenda. His draft slides are full of volunteer anecdotes, and he suspects the directors will skip past them and ask about money.

Claude can turn his program data into a dashboard or slide deck, and for board members the metrics to put forward are financial health and risk indicators. Those are what this audience wants, so they deserve the emphasis before the visuals are finalized.

He uploads the data as an XLSX or CSV file with time periods, program names and the measurements he tracks. With code execution and file creation enabled in settings, he asks: "Build an Excel dashboard for our board of directors. Lead with financial health and risk indicators." Naming the board as the primary audience tells Claude how to set the complexity and emphasis of the charts.